Sign in with Claude, the beta that Anthropic announced on December 16, 2026, lets developers offer Claude as a sign-in option, and it comes with a billing option for some of them. If a developer's customers use Claude Platform, the developer can also let organizations link their billing. Two conditions apply: the customers must use Claude Platform, and only eligible organizations can link.